Sending a message or an answer does not always mean that it is read right away in Claude Managed Agents (beta) with async tools. It can sit unread until the next input reaches the thread. That happens when a thread at `requires_action` still has a call waiting on you and the server's attempt to run it again meets an error from outside a model request. The event to look for is a `session.error` whose `retry_status` type is `exhausted`, followed by another `requires_action` idle event.